**Who can choose how long Claude Enterprise data is stored**

Deciding how long chats and projects are kept before deletion is restricted by role in a Claude Enterprise organization. A member who wants a particular retention period, such as 90 days, cannot set it unless that member has the required role. The custom data retention controls, available to Enterprise plan customers, require the person setting the period to be either an Owner or the Primary Owner.